**Giving Claude a copyable step list plus detailed directions**

To pair a compact progress tracker with full guidance, an Agent Skill author opens with a line such as "Copy this checklist and track your progress:". Items in the form `- [ ] Step 1: Read all source documents` follow inside a code block. After the block, every step reappears as a bold heading with instructions beneath it:

```markdown
**Step 2: Identify key themes**

Look for patterns across sources. What themes appear repeatedly? Where do sources agree or disagree?
```

Together, the copy instruction, code block and per-step headings make up the Skill workflow checklist pattern.